Adding a new workload identity federation rule in the Claude API takes a `POST` request to `/v1/organizations/federation_rules`, and that operation is named Create Federation Rule. Seeing which rules exist takes a `GET` request to the identical path, which is List Federation Rules. The path contains no rule ID in either case. Each of these beta calls is authenticated with an `org:admin`-scoped OAuth access token, as Admin API keys are not accepted.